Two teams at a game studio configure the same developer machines. The developer-tools team deployed managed settings for Claude Code. Later, the desktop team set tool locks for plugin MCP servers in Claude Desktop on 3P, and testers say those locks seem to have no effect.

The desktop team's locks live in `orgPluginSettings`, the managed-configuration key (since version 1.8089.0) that locks tool permissions on the MCP servers that plugins provide. Claude Code managed settings usually win over it unless `parentSettingsBehavior: merge` is set. The first thing for the two teams to check is therefore whether `parentSettingsBehavior` has the value `merge`.

"Usually" is a real qualifier: the precedence is the common outcome, not a guarantee, so the teams should test on a device that has both configurations. They should also confirm the app version on it, since an older version ignores `orgPluginSettings` and enforces no locks.